**Q: Asana connector for Claude: which tools have "preview" in the name?**

Three of the tools named on the Asana connector's Claude marketplace listing end in `_preview`:

```
create_project_preview
create_task_preview
search_tasks_preview
```

Two of them begin with `create`, one for projects and one for tasks, and the third begins with `search` and refers to tasks. Among the fifteen tool names shown on the listing, `create_project_preview` and `create_task_preview` are the only ones that start with `create`. The suffix is part of each identifier, so the exact name is `create_task_preview`, with `_preview` included. The Asana connector is the integration that gives Claude access to Asana's Work Graph.